# Design note: whose account is Claude Tag acting on?

Claude Tag is Claude working in Slack for a Claude organization on a Team or Enterprise plan. Some of its activity belongs to the organization or to Claude itself, and some belongs to an individual member. The split shows up in both billing and tool access.

**Billing.** Channel work is charged to the organization's usage balance rather than to anyone's seat, and the Claude Tag monthly spend limit sets how much of that balance it may use in a month. A one-to-one direct message is different when the member has connected a Claude account: it runs on that member's own claude.ai account, outside the limit.

**Tool access through a member.** Personal connectors are the connectors a member has on claude.ai. After launch, Claude can use them for that member's requests in a channel, with the member approving the use. Admin settings need no connection for this.

**Tool access through Claude.** An organization can also connect a tool on the Claude Tag admin page with credentials that are Claude's and not a person's. Claude then works in that tool and can use it for work it begins on its own.

For tools other than GitHub, that credential is created while signed in to the tool as Claude. The tool's connection guide names which kind to make, typically an API key or personal access token from the tool's settings. Ownership decides attribution: because the key sits in Claude's account, the tool's audit log records Claude's actions under Claude's name.